**When to stop re-uploading plugin files after scan errors**

Uploading identical plugin files over and over is not the way to clear a persistent content scan error. One condition tells you to stop and take the problem to support: unchanged files were scanned anew and hit the same error. In Plugins API terms, the new scan's `content_scan` object shows `status` as `errored`, and its `reason` matches the one from the earlier scan.